Mid-conversation system messages are entries with `role: "system"` that are placed after a user turn in the `messages` array of a Messages API request. They launched on May 28, 2026, for Claude Opus 4.8 and need no beta header. Their position in the array is subject to placement rules. The feature preserves prompt cache hits when the instructions for the model change partway through a long-running session.